To save effort, the lead on an airline crew-scheduling assistant suggests letting the deploy pipeline reach every Claude API workspace, "in case we need it later." Today the pipeline deploys into a single research workspace.

A Workload Identity Federation rule, which lets a workload trade its identity token for a short-lived access token, has two settings for workspace reach. The one to prefer is `workspace_id`. Use `applies_to_all_workspaces` only when the rule must apply to every workspace in the organization, which isn't true of this pipeline. With Anthropic's Terraform provider, the argument goes inside `anthropic_federation_rule`:

```hcl
workspace_id = anthropic_workspace.research.id
```

If a rule does cover all workspaces or more than one, the pipeline's federation profile file names the workspace to use through its own `workspace_id` setting.